**Is there a way to make Claude Code stop narrating everything and just give me the result?**

Yes. Claude Code 2.1.237 added a built-in output style called "Concise". With it selected, Claude puts the results first and leaves out the preamble and the running narration. The changelog says the work is done just as thoroughly as before, so the style changes how the response is presented and does not reduce the effort behind it. To turn it on, open `/config` in Claude Code, go to the Output style option and pick Concise.